On a lab workstation that several researchers use, Mei started Claude Code and saw `Claude Code couldn't read <path>, which another account owns`, with a real file path in it. She suspects that the file holds something she still wants and wonders whether it is lost.

Claude Code has moved the file, and the message tells her where: the new location follows the words `It moved the file to`. Because a different account owns the file, Mei reads it at that location with `sudo`.

There is a deadline. Claude Code's retention sweep, a cleanup that deletes files, will remove this one, so she should copy out whatever she needs before the sweep gets to it instead of treating the moved file as permanent storage.